Tired of approving one shell command after another, a front-end developer wants a few short entries in Claude Code that cover whole families of commands. Some share a beginning, some share an ending, and some differ only in the middle.

Claude Code 2.1.0 added wildcard pattern matching for Bash tool permissions, using `*` at any position in a rule. The changelog gives three examples:

```
Bash(npm *)
Bash(* install)
Bash(git * main)
```

`Bash(npm *)` puts the wildcard at the end, after `npm`. `Bash(* install)` puts it at the start, before `install`. `Bash(git * main)` places it in the middle, between `git` and `main`. Because `*` can go anywhere in the rule, she can write one permission rule for each of her three families.